Claiming work items and keeping them alive is a loop you don't have to code against endpoints in self-hosted Claude Managed Agents (beta), as long as you use the worker helpers, which handle it for you. One platform carries a different expectation. On Claude Models on Google Cloud (Anthropic managed), where availability is also beta, you write your own worker, and that worker calls the Environments Work endpoints.